**Q: Speed-to-lead skill, Anthropic's Small Business plugin: what does Claude look for in my data when drafting lead criteria?**

Five things. When the skill has no qualification criteria stored, it directs Claude to pull from closed-won deals in HubSpot and paying customers in QuickBooks and to work out:

1. What services the won deals actually involve.
2. What size and type of customer the business serves.
3. What geography it covers, and how far out the owner realistically travels.
4. What deal sizes are worth the owner's time.
5. What patterns show up in deals that were lost or refunded.

Those findings become a draft of the criteria, which Claude shows to the owner for a single correction pass.